Privacy Legal is a plugin listed on the Claude marketplace at claude.com/marketplace/plugins/privacy-legal. Its listing describes five kinds of work. The plugin triages processing activities and generates Privacy Impact Assessments (PIAs). It reviews Data Processing Agreements (DPAs) as either controller or processor, drafts responses to Data Subject Access Requests (DSARs) within statutory timelines, and monitors policy drift against practice.